Traffic to a game studio's prompt-checking server fell sharply overnight. The on-call engineer, Tomas, sees calls from a few teammates but none from the build scripts that use an API key, and none from the studio's Slack conversations with Claude.

That pattern matches one Inference hooks setting, and the Compliance API activity feed (`GET /v1/compliance/activities`) shows its state. Inference hooks send requests to the organization's endpoint for a verdict. In the `inference_hooks_config_updated` activity, `rbac_inclusion_enabled` records whether they apply only to members whose role grants the Inference hooks inspection permission.

When it is on, three kinds of requests are not sent to the endpoint: those from members without that permission, those not tied to a member (such as API key requests), and those from Claude in Slack conversations. Null means off: either nothing has been saved for it, or it is not available to the organization.